**How a cloud session reaches GitHub without holding the credential**

A Claude Code cloud session in an Anthropic-hosted environment can work with GitHub even though the user's GitHub credentials never enter its virtual machine (VM). What sits in the VM is a different credential, short-lived and scoped to the session. The actual GitHub credential stays encrypted on Anthropic's servers and is added server-side as GitHub traffic goes through an Anthropic proxy. This arrangement is called credential protection. Self-hosted environments differ, because git credentials there are the deployment's responsibility.